# Troubleshooting: a deleted agent proxy profile shows zero or too few deletions

This entry covers the `ccr_agent_proxy_profile_deleted` activity in the Compliance API feed (`GET /v1/compliance/activities`). The activity is recorded when a Claude Code agent proxy profile, a reusable bundle of access policy, is deleted.

**Symptom: `deleted_credential_count` is 0, but the profile had credentials.**

Look at `deleted_credentials_unknown`. When it is true, the number could not be determined. The count is then reported as 0 and no per-credential deletion activities were emitted, although the deletion may have destroyed credentials. An abbreviated event of this kind looks like this:

```json
{
  "type": "ccr_agent_proxy_profile_deleted",
  "profile_id": "capp_01HX...",
  "deleted_credential_count": 0,
  "deleted_credentials_unknown": true,
  "deleted_destination_count": 3,
  "deleted_destinations_unknown": false,
  "deleted_rule_count": 140,
  "deleted_rules_unknown": false
}
```

Record the credential total as "unknown". All three counts are best-effort, and `deleted_destinations_unknown` and `deleted_rules_unknown` qualify `deleted_destination_count` and `deleted_rule_count` in the same way.

**Symptom: the count is higher than the number of individual deletion activities.**

A profile deletion also emits a `ccr_agent_proxy_destination_deleted` activity for each destination and a `ccr_agent_proxy_rule_deleted` activity for each rule removed with it, and both kinds have `deleted_with_profile` set. Each kind stops at 100 per profile deletion. For the event above, expect three destination activities but no more than 100 rule activities for the 140 rules.